Ready to move the whole finance department to the new permission setup, Gareth selects every name in it. One of those names is the controller, who also administers the company's Claude workspace.

He should take her out of the selection. On a Claude Enterprise plan, switching an Owner or Admin to the "Custom" role removes their Owner or Admin access. Owners and Admins get their permissions directly from those roles, whereas a member set to "Custom" gets only what the custom roles assigned to their groups provide.

Owners and Admins should be migrated only when the intent is to replace their access with custom role permissions, which can delegate specific admin access such as billing or user management. In that case, Gareth configures those admin permissions on a custom role and confirms the controller's group is assigned to it first. Otherwise, the Role filter in Organization settings > Members helps him leave Owners and Admins out.